A string such as `arn:aws:bedrock-agentcore:us-east-1:111122223333:runtime/example-sandbox-a1b2c3d4e5` is an Amazon Resource Name (ARN) for a `bedrock-agentcore` runtime, and it is how the sample Managed Agents session on Amazon Bedrock identifies its environment. A developer reading the example 200 response of `GET /anthropic/v1/sessions/{session_id}`, the beta Claude API endpoint called Get Session (Amazon Bedrock), finds this runtime ARN in the top-level field `environment_id`.